Say a security control in claude.ai was recorded as Failed, and later a colleague records it as Completed. If the save is not refused, Anthropic swaps out the earlier fields, so the stored value, time and account now come from the newer entry. What happens to the earlier written answer is not fixed, because it may be retained, overwritten, or removed. This is the effect of attesting again to a control on the Security posture page.